"Your first 10 minutes with Claude Cowork" is the getting-started routine Austin Lau of Anthropic laid out in his June 3, 2026 article on Claude Cowork best practices. It has five steps. First, open the Claude desktop app and switch to the Claude Cowork tab. Second, give Claude something to work with. Third, tell Claude the outcome you want. Fourth, start with a real task you know well. Fifth, make Claude ask you questions before it starts.